# Worked example: adding an organization to a Claude for Government tenant

Priya, a tenant administrator, brings a new organization into a tenant that already uses the Claude for Government Web import. She is working after release 2026.12.04.1.

**The import.** She expects to find the import available. Release 2026.12.04.1 changed new organizations to start with the Claude for Government Web import turned on in tenants that already use it. There is one exception: tenants whose members came from more than one organization in the web app. Priya's members all came from a single one, so the import starts on. Had members not been offered it, her next step would have been to ask Anthropic to turn it on.

**Seats.** On the **Group mappings** page she maps a group of 40 people to a seat tier that has 25 free seats. A warning appears. Release 2026.12.02.1 added it for exactly this case, where the tier has fewer free seats than the group has members. She maps the group to a tier with enough room.

**An account outside the directory.** One account in the organization isn't managed by the directory, and its owner has left the project. Priya opens the menu on that account's card on the **Users** page and chooses **Deactivate**. Release 2026.11.24.1 added this option along with **Reactivate**, for accounts that the directory doesn't manage.

**Checking usage.** Later she opens **Analytics** from the tenant portal's menu. The page was added in beta in release 2026.12.02.1, showing usage for each organization in the tenant and estimated spend on self-managed seat tiers, with totals for selected organizations and CSV downloads. Because of a change in 2026.12.04.1, it opens on the last 30 days of usage.